An easier text closes off grade-level engagement for below-level students instead of building toward it, according to Anthropic's guidance for differentiating English language arts lessons. For that reason Claude is told to give the Below, At and Above tiers one grade-level text, leave its complexity unchanged, and scaffold how students get into it. The guidance calls this the foundational ELA differentiation principle and lists it as rule R3, on text access, in the `k12-lesson-differentiation` skill's `references/ela.md`.